A bike shop earns money from sales, repairs and rentals, and its books list expenses under many headings. The owner wants one profit number to base an estimated tax payment on. With QuickBooks connected, the tax-season-organizer skill in Anthropic's small-business plugin uses its quarterly mode. It pulls a Profit & Loss report for January 1 through the last day of the most recently completed quarter and captures three fields. `Total Income` is gross revenue. `Total Expenses` is all operating expenses. `Net Ordinary Income` is income minus expenses, and it is the basis for the tax calculation. If QuickBooks returns multiple income or expense categories, as it might for this shop, they are summed, because the goal is a single bottom-line net profit figure. The mode covers US federal tax.